Code that handles event data from the Claude API's beta webhooks can meet 51 different object shapes. Among them are the objects for a session that was created, one that is pending and one that is running, named `BetaWebhookSessionCreatedEventData`, `BetaWebhookSessionPendingEventData` and `BetaWebhookSessionRunningEventData`. The single type that groups all 51 alternatives, these three plus 48 others, is the union `BetaWebhookEventData`.